Google Cloud projects, and not workspaces, set the isolation boundary for untrusted workloads when you self-host sandboxes for Claude Managed Agents (beta) on Claude Models on Google Cloud (Anthropic managed). The reason is the worker, the process you write that calls the Environments Work endpoints. Its IAM role applies to every workspace in the project, so the project is the smallest unit that bounds it. Anthropic's guidance for this platform is to place each untrusted workload in a project of its own.